The `unauthorized_client` error at the code exchange, in the Beta Service for signing in with Claude, can follow from a timing problem: the person approved a request containing `offline_access`, and **Offline access** was turned off afterward. Turn **Offline access** back on, then submit the same code again before it expires, because this refusal doesn't consume it. When the error has any other cause, contact your Anthropic account team.